Connecting the Field monitor agent in Claude Managed Agents to Notion is a two-part job inside `agent.md`. One part says where the server is: a URL-type server at `https://mcp.notion.com/mcp`, given the name `notion`. The other part puts a toolset in the agent's tool list and refers to the server by that same name. These are the `mcp_servers` entry and the `mcp_toolset` tool:

```yaml
mcp_servers:
  - name: notion
    type: url
    url: https://mcp.notion.com/mcp
tools:
  - type: agent_toolset_20260401
  - type: mcp_toolset
    mcp_server_name: notion
```